**Account identity by platform**

Under preserved thinking, blocks from Claude Fable 5.2, Mythos 5.2, Opus 5.6, Sonnet 5.6, Sonnet 5.5, and Haiku 5.5 work only in the account that produced them or a linked one. The account is:

* **Your organization** on the Claude API, Claude Platform on AWS, Claude Models on Google Cloud (Anthropic managed), and Microsoft Foundry.
* **Your AWS account** on Amazon Bedrock.
* **Your Google Cloud project** on Claude Models on Google Cloud (Google managed).